A session has produced a surprising result, and a developer wants to look back at the agent's behavior and at how much it consumed. Claude Managed Agents offers a place in the Claude Console for seeing what the agent did, along with usage totals kept for each session that show what it used. The Console tool is the session viewer.